# Code review: a launch script for the MCP Inspector in Docker

A teammate wants to use the MCP Inspector's **Apps** tab, which shows MCP Apps (tools that carry a UI widget), and to keep secrets between runs. The submitted command:

```bash
docker run --rm --init -p 6274:6274 \
  -v mcp-inspector-data:/home/node/.mcp-inspector \
  -e MCP_INSPECTOR_SECRET_KEY="$KEY" \
  ghcr.io/modelcontextprotocol/inspector
```

**Blocking: `-p 6274:6274`.** With no address prefix, the port opens on every host interface, exposing a process-spawning backend and the page that discloses its token to the local network. The image's `DANGEROUSLY_BIND_ALL_INTERFACES=true` exists because a container has to bind the wildcard address to be reachable through `-p`; it covers the container's interfaces, not the host's. Prefix every published port with `127.0.0.1:`.

**Blocking: key in an environment variable.** Anyone who can run `docker inspect` or `docker exec` can read it. Mount the key as a file, point `MCP_INSPECTOR_SECRET_KEY_FILE` at it, and use the same key each run.

**Missing: the sandbox port.** The **Apps** tab needs port `6275` published too, and `6278` for an app that declares `_meta.ui.domain`. Use identical numbers inside and outside, because the browser is given the in-container port.

**Minor: `--init`.** The image's entrypoint, `tini`, already reaps processes left by `npx`-launched stdio servers and forwards signals. The flag belongs only in a command that overrides the entrypoint.

Revised command:

```bash
docker run --rm -p 127.0.0.1:6274:6274 -p 127.0.0.1:6275:6275 \
  -v mcp-inspector-data:/home/node/.mcp-inspector \
  -v "$HOME/.config/mcp-inspector/secret-key:/run/secrets/mcp_inspector_secret_key:ro" \
  -e MCP_INSPECTOR_SECRET_KEY_FILE=/run/secrets/mcp_inspector_secret_key \
  ghcr.io/modelcontextprotocol/inspector
```